**Q: Claude's diagnosis in our oncall-kit channel turned out to be wrong, and I found the real cause myself. I gather that if I report it, the playbook only changes after a person reviews the fix. Correct?**

Correct. ONBOARD.md in Anthropic's oncall-kit says to state in the thread that the diagnosis was wrong and include what you found. The Claude on-call agent then logs the correction. If the mistake exposes a gap in a playbook, one of the markdown files that shape the agent's behavior, it proposes a playbook fix as a pull request for a human to review. The pull request is conditional on there being such a gap.